**Q: I heard about Inference hooks for Claude. That's just a webhook that logs prompts after the fact, right?**

A: Not quite: Inference hooks act before the model runs. You point Claude at your organization's AI security server, and each governed prompt is held until that server returns an allow or deny verdict. Inference proceeds only after the verdict step. The feature covers governed prompts across claude.ai, Cowork, and Claude Code. Requests to your server are signed, and failure handling is configurable. There is a record too, since every denial is written to the compliance Activity Feed. Inference hooks entered beta on August 5, 2026, for Claude Enterprise organizations.